**`$.prompt.submit`: `wait: false` and `consent`**

`$.prompt.submit` is the call with which a mod (plugin code extending Claude Code) sends a prompt. Claude Code 2.1.333 (November 30, 2026) added `wait: false`, which made the prompt enter the running turn at its next step instead of waiting for the turn to end. The release also added `consent` to the call, along with `next.origin.isByPerson`, so that a prompt sent in answer to the user's press, typed command or answer counted as a turn the user started.